**Waiting and trying again when ending a connection**

Three kinds of trouble at `https://auth.claude.com/v1/oauth/revoke`, part of the Claude Platform OAuth beta, call for backing off and resending. Work that stopped before finishing shows up as `503`; resend identical parameters, but obtain a fresh client assertion (the JWT your identity provider signs) first. A processing failure inside `auth.claude.com` shows up as `500`, and if it persists you contact support or your account team. An excess of failed requests from the IP address you call from shows up as `429`.